**The human didn't type the tool output, so I assumed it belongs in an assistant message. Which role should carry it in the Claude API?**

The user role. After your application runs the tools that Claude requested, the outputs are formatted as `tool_result` blocks and placed in a user message. The follow-up request has three parts:

1. The original messages.
2. The assistant's response, which is the one containing the `tool_use` blocks that asked for the tools.
3. A user message with the `tool_result` blocks.

The assistant message in that list is Claude's own earlier response, which you include in the new request. Your tool outputs go in the user message that follows it.